**Q: My understanding is that the is-this-a-problem skill's example for adding an LLM is a "needs a look" with a handoff to AI governance, not a hold. Correct?**

Correct. That sample reply, from the product-legal plugin in Anthropic's claude-for-legal repository, carries the ⚠️ marker rather than 🛑:

```
⚠️ Needs an AI governance triage — adding an LLM to this workflow means we need
to check the use case against the registry and confirm an AIA is done before it
ships. Takes a day. Want me to run `/ai-governance-legal:use-case-triage` now?
```

Two things happen before shipping: the use case is checked against the registry, and the AIA, an assessment that an AI use case may require, is confirmed done. The sample estimates a day and offers to run `/ai-governance-legal:use-case-triage`.